A legal research startup reads Anthropic's flagged cases over HTTP, then points the same code at case files in its cloud bucket. It crashes on a missing key and on an empty close reason.

The two formats handle absent values differently. In the Safety Cases API (beta, part of the Compliance API on Claude Platform), `transcripts[].user_profile_id` is `null` when there is none or when the message is more than 28 days old. A closed Safety Case there always has a `status.reason`.

A Safety Case file, which Anthropic can write to a bucket in the customer's own cloud account, leaves the `user_profile_id` key out if there is none, and its `status.reason` can be `null`. Code that reads files must check that the key exists, and check `status.reason` before reading `status.reason.type`.